After moving his yoga studio's booking site to a new address, a part-time web developer finds that connecting a Zoom account now ends in error 4709. The message is "Redirect URI mismatch," which the Zoom plugin's zoom-oauth skill calls the most common Zoom OAuth error. It concerns the `redirect_uri` parameter sent in the request:

```
https://zoom.us/oauth/authorize?response_type=code&client_id={CLIENT_ID}&redirect_uri={REDIRECT_URI}
```

The fix is to make that value match the app configuration exactly, including any trailing slash. An address that ends in a slash on one side and lacks it on the other counts as a mismatch. He should compare the two values character by character and correct whichever is out of date. The skill keeps a dedicated guide at `troubleshooting/redirect-uri-issues.md`.